**We'd like an agent that picks up when customers ring us, not only one that dials out. Can Claude set up a number for that with Speko, and is there any step first?**

It can. The Speko plugin, listed in the Claude marketplace, lets Claude buy a phone number so that a voice agent takes inbound calls, meaning calls that come in to that number. There is one condition before the purchase: Speko's listing says the number is bought after a short business declaration. Once that declaration is done and the number is bought, the agent can answer incoming calls on it.